**Turning Jira's JSON descriptions into readable text, and tagging people**

A Jira Cloud description arrives as a JSON tree, which is awkward to read directly. One fix is to ask Jira for HTML by adding `expand=renderedFields` to the request; another is to traverse the tree and join the `text` nodes together. When writing, a person is tagged by their `accountId`, Jira Cloud's user identifier, using `{"type":"mention","attrs":{"id":"<accountId>"}}`. Both techniques are described by the jira plugin in Anthropic's claude-tag-plugins repository, and both apply to Atlassian Document Format (ADF).